Pass rate and break share need to be read side by side when a fix alters behavior. Break share counts conversations in which a history edit invalidated thinking blocks on a Claude API model with preserved thinking, Opus 5.5 for example; pass rate tracks quality. Teams lacking an eval can get both by freezing 20-30 real conversations from a capture, judging each by golden-output diff, short rubric or automated checker (the cheapest that fits), and replaying one configuration per run. Together these make up the minimal eval recipe.